A custom widget in Claude for iOS (beta on Pro, Max, and Ultra plans) can use one connected app, also called a connector. A scheduled task can combine content from more than one. The user is responsible for following the terms of the services that the widget uses, including any limits those services set on automated access.